**Explaining where the fluency comes from**

A developer at a museum is preparing an exhibit kiosk that uses Claude, and the curator wants an accurate placard. Her draft says that people first taught the model by labeling millions of correct answers.

The first stage of training works differently. It is called pretraining, and it uses a large corpus of text that is unlabeled. Claude's underlying model is an autoregressive language model, and models of that kind are pretrained on a single objective: predict the next word, given the text that came before it in the document.

A corrected placard could read: "The model behind Claude first learned by predicting the next word across a large body of unlabeled text." Later stages, fine-tuning and reinforcement learning from human feedback (RLHF), refine the pretrained model so it is more useful for many tasks.